The sprint entity of Canopy, a JIRA-like app described by a build plan in Anthropic's archived riv2025-long-horizon-coding-agent-demo repository, has a `status` that is one of future, active or completed. A sprint may state its objective in the optional `goal` field, and both `startDate` and `endDate` are optional. The `velocity` field is a number calculated as the story points completed, story points being the estimates attached to issues.